In the shell output of a payroll-reconciliation agent, an engineer spots a live access token in plain text. The client secret was stored in a vault on Claude Managed Agents, so the engineer had assumed that everything derived from it was hidden too.

Secret substitution is outbound only. For an `environment_variable` credential, the real value replaces the sandbox's placeholder as a request leaves, but responses come back untouched. The payroll client logs in with an OAuth client-credentials grant, exchanging the vaulted secret for a session token, and that token arrives in the sandbox unredacted.

Move the exchange out of the sandbox. The engineer's own backend performs the grant and stores the resulting token in the vault in place of the client secret, for example with `client.beta.vaults.credentials.create(...)`. The agent then handles only a placeholder for the token. Secret values can be updated, so the backend can write a newer token later.